**Does anything check outreach-composer's drafts for that AI-written feel before I see them, or is catching it my job?**

A check comes first. Step 4 of the outreach-composer skill in Anthropic's Small Business plugin tells Claude to run every draft against `reference/slop_test.md` before showing the owner anything. That file, the "slop test," catches the specific patterns that make copy read as machine-written. The skill says the step is not optional and is not a formality. It describes the check as the difference between copy that gets sent and copy that the owner rewrites by hand, and hand rewriting is the outcome the skill exists to prevent.